**Q: Our organization uses FIFO in TRES Finance, but for one sale I'd like to pick which purchase it came from. I believe that's possible without changing the whole strategy. Is it?**

It is, through spec-ID rules, also called specific lot disposal. In TRES Finance, a spec-ID rule lets you specify exactly which acquisition lot to use when disposing of an asset. The rule overrides the default cost basis strategy, such as FIFO (first-in, first-out, where the earliest acquired lots are disposed first), for specific transactions. The tres-cost-basis skill in the TRES Finance plugin for Claude Code views these rules with the `costBasisSpecIdRule` query and sets them with the `setSpecIdRules` mutation.